In a woodworking app that turns a bookshelf design into a cut list, the prompt tells Claude to do its arithmetic between two marker lines, and a regular expression strips that part out before display. When a marker goes missing, hobbyists see half-finished sums mixed in with their board lengths.

Thinking on Claude Platform makes this separation part of the response format. It acts as scratch paper: Claude works through the problem first and holds that work apart from the answer. The Messages API returns the work in thinking blocks, which are placed before the answer, and the answer arrives in a text block of its own.

The developer can drop the markers, send `thinking={"type": "adaptive"}` from the Python SDK, and display only the blocks whose `type` is `"text"`. Tasks with several steps, such as fitting many parts onto few boards, benefit most.